**Newer models inherit old betas, don't they? I plan to use the 300k output option with Claude Sonnet 5.6.**

Claude Sonnet 5.6 is not on the list of supported models. Up to 300k output tokens is available on the Message Batches API when you send this beta header:

```
output-300k-2026-03-24
```

The listed models are Claude Opus 5.5, Opus 5, Sonnet 5.5, Sonnet 5, Haiku 5.5, Opus 4.8, Opus 4.7, Opus 4.6 and Sonnet 4.6. Missing from the list are Claude Sonnet 5.6, Claude Opus 5.6, Claude Fable 5.2 and Claude Mythos 5.1, each of which has a 128K maximum output on the synchronous Messages API. For a 300k response from a Sonnet model, choose Claude Sonnet 5.5, Sonnet 5 or Sonnet 4.6, use the Message Batches API, and include the beta header.